**Using stored or temporary AWS credentials for Claude on Bedrock**

If your AWS keys already live in `~/.aws/credentials`, or in the `AWS_ACCESS_KEY_ID` and `AWS_SECRET_ACCESS_KEY` environment variables, a Python or TypeScript client for Claude on Amazon Bedrock can get them from the default AWS credential providers. Passing keys directly is the alternative. A session token for temporary credentials has its own option, spelled `awsSessionToken` in TypeScript and `aws_session_token` in Python. Both languages name the client `AnthropicBedrock`, shown here in TypeScript:

```typescript
import AnthropicBedrock from "@anthropic-ai/bedrock-sdk";

const client = new AnthropicBedrock({
  awsAccessKey: "<access key>",
  awsSecretKey: "<secret key>",
  awsSessionToken: "<session_token>",
  awsRegion: "us-west-2"
});
```